`NotFoundException` is a typed exception in the Claude API Java SDK, imported from `com.anthropic.errors`. That package groups the SDK's exception classes, and `RateLimitException` and `AnthropicServiceException` are further members. The three names are a sample: the package holds other typed exceptions as well. Their imports look like this:

```java
import com.anthropic.errors.NotFoundException;
import com.anthropic.errors.RateLimitException;
import com.anthropic.errors.AnthropicServiceException;
```